# Lecture notes: why scripts act as the judge in plan-validate-execute

**Setting.** Agent Skills give Claude instructions and scripts for a task. They run in a code execution environment with three capabilities: access to a filesystem, bash commands, and code execution.

**1. The problem.** Complex, open-ended tasks leave room for Claude to make mistakes. An author wants those mistakes found early.

**2. The pattern.** In plan-validate-execute, Claude expresses its plan in a structured format, a script validates the plan, and Claude then executes it. The structured plan is a verifiable intermediate output.

**3. Who writes the validator.** The Skill's author should. For deterministic operations, scripts are preferred: bundle a file such as `validate_form.py` instead of instructing Claude to produce validation code.

**4. What running the validator costs.** Claude can invoke a bundled script through bash without loading its full contents into the context window. Tokens are spent on what the script outputs.

**5. What the pattern delivers.**

| Property | Reason |
|---|---|
| Early error detection | The validator finds problems before changes are applied |
| Machine verification | A script's verdict is objective |
| Reversible planning | Claude iterates on the plan and leaves the originals alone |
| Clear debugging | Error messages identify specific problems |

**6. When to reach for it.** Four situations call for the pattern: batch operations, destructive changes, complex validation rules, and high-stakes operations.

**Discussion prompt.** Take a Skill that overwrites many files in one run. It is both a batch operation and a destructive change. Decide what its structured plan would contain and what a script could check in that plan before any file is overwritten.